The standard, the misconceptions and the exit ticket go into `from_shared` blocks, and bold fields go into `labeled` blocks, when Claude builds an English language arts teacher plan. A Markdown outline fixes what the plan contains and in what order: a `##` heading such as `## Learning Objective` maps to one entry in the document's `sections`, and the text beneath it supplies that entry's blocks. This mapping governs the document with `id: teacher_plan` in the `k12-lesson-differentiation` skill of Anthropic's anthropics/k12-teacher-skills repository.